At home on his personal Max plan, Oyelaran lets Claude work through long tasks without pausing for approval. At the engineering firm where he works, which is on a Team plan, he tries to pick the same hands-off option and finds he can't select it.

The option is **Auto**, one of Claude's two permission modes in the unified experience that joins chat and Claude Cowork. In Auto, Claude continues without asking about each step, and automated safety checks run before most actions. On Team and Enterprise plans, an admin can turn Auto off for the whole organization, and members can't choose it while it's off.

Oyelaran would need to raise the matter with his admin, who sees the mode named **Automatically approve** in admin settings. Meanwhile he works in the other mode, **Manual**, where Claude asks before using new tools or opening new sites.